**We revoked our MCP tunnel setup token months ago, and now we're putting the stack behind a TLS-intercepting proxy. I can treat this as a "no setup token" install and leave `tunnel-gateway` alone, right?**

Not if the setup component created your running install's certificate authority (CA). In Claude Enterprise, such an install picks its images as though it still uses a setup token, and revoking the token doesn't change that. The reason is that a later setup run can fail without the forward proxy's CA.

The `tunnel-gateway` image runs the setup component, so add the forward proxy's CA to it. If the tunnel client is exempt from inspection, that is the only image to build. If all connections are inspected, build `tunnel-client` as well.